When a trial evaluates several study interventions, the protocol has to keep each product clearly distinct and account for the placebo or control throughout. A control with different handling gets its own separate description, a control with identical handling gets a statement to that effect, and irrelevant parts are marked not applicable. These instructions govern Section 6.1, Study Intervention(s) Administration, and Section 6.2, Preparation/Handling/Storage/Accountability, along with their subsections, in the NIH/FDA protocol template found in Anthropic's Clinical Trial Protocol skill.